The crypto library in a ferry operator's ticketing backend rejects a signature as malformed. Its developer decoded the base64 text at the end of the signature line and passed the whole result in.

Checkpoints of the Access Transparency transparency log (beta, Compliance API) pack two things into that value. The first 4 decoded bytes are the signer's `key_hash`; match them to a `log_keys[].key_hash` from `GET /v1/compliance/transparency_log/keys` to select the public key. Only the remaining bytes are the signature. The signed message is the note body: every byte before the blank line, with the body's trailing newline included. This Python separates the parts of a raw checkpoint response:

```python
import base64

head, signature_block = raw.split(b"\n\n", 1)
note_body = head + b"\n"
for line in signature_block.splitlines():
    decoded = base64.b64decode(line.split()[-1])
    key_hash, signature = decoded[:4].hex(), decoded[4:]
```

Then verify `signature` over `note_body` according to the selected key's `algorithm`.